A developer at a tutoring startup logs every Claude API response from a math helper. One answer is three sentences long, yet the usage record shows far more output tokens than three sentences could hold. She suspects a counting bug.

The gap comes from thinking, the reasoning that Claude does before it answers. Output tokens count that reasoning in full, while the response displays only a summary of it or nothing at all. The text on screen is therefore a poor guide to the output total.

One field in the response settles the question:

```text
usage.output_tokens_details.thinking_tokens
```

It reports how much of the output went to thinking. By logging it beside the output total, she can see which homework questions drew long reasoning behind a short reply.